To save effort, the developer of a menu-costing agent for restaurants collects the credentials of all running sessions in one shared env file and loads that file into every container. His launcher also echoes each `docker run` setup, values included, to a log.

Both habits conflict with how Claude Managed Agents self-hosted sandboxes (beta, header `managed-agents-2026-04-01`) work. The worker is the process inside the sandbox that runs a session's tool calls, and the commands that the agent runs can read the worker's environment variables. Whatever goes into the container is therefore visible to the agent.

The credential in question is the work item's `secret`, which Anthropic issues for one session and which the worker reads as `ANTHROPIC_WORK_SECRET`. He should give each secret only to the sandbox that serves its session, drop the shared file, and remove the secret from all log output.